**If an object gets deleted or archived outside Terraform, does the Anthropic provider always just recreate it? I got an error on a service account.**

In the usual case, the Anthropic Terraform provider's next plan warns that the object no longer exists and proposes creating it again.

Your error matches an exception that depends on the credential. For service accounts, workspace service accounts, and federation resources, a federation profile or a login that lacks the `org:admin` OAuth scope receives an error in place of the warning and proposed re-creation. Check which credential the provider is using and whether it carries `org:admin`.